Color and typography tokens, text and image rules, and documented template variants are the parts of a brand email design system as one Claude marketplace listing describes it. The design system is meant to be reusable. Within the Email Template Design – Automations.app plugin, which builds responsive HTML email templates, the skill that produces it is called `email-brand-template-system`.